### The `with ... stream(session.id)` block comes before `user.message`

`client.beta.sessions.events.stream(session.id)` is entered as a context manager in the Anthropic Python SDK and yields the events of a Claude Managed Agents session. In a loop that handles custom tools, this stream has to be open before the `user.message` event goes out, so the send sits inside the `with` block:

```python
with client.beta.sessions.events.stream(session.id) as stream:
    client.beta.sessions.events.send(
        session_id=session.id,
        events=[{"type": "user.message", "content": [{"type": "text", "text": "..."}]}],
    )
    for event in stream:
        ...  # handle agent.custom_tool_use and other events
```